**Q: I've built small retrieval setups before, but this project has a very large pile of documents. I assume the Claude Cookbooks' LlamaIndex examples stop at basic RAG, so I'm on my own?**

They go further than basic RAG (retrieval-augmented generation). The `third_party/LlamaIndex` folder in anthropics/claude-cookbooks includes `Multi_Document_Agents.ipynb`, a notebook that helps developers build an efficient RAG pipeline for a large number of documents. It is separate from `Basic_RAG_With_LlamaIndex.ipynb`, which helps with building RAG pipelines using LlamaIndex in general. Both belong to a set of six cookbooks for building LLM applications using Anthropic and LlamaIndex, a data framework for LLM-based applications that benefit from context augmentation.